**What happens when an Identity Center token expires under a named profile**

A user of Claude Desktop on 3P whose organization reaches Amazon Bedrock through a named AWS profile sees no prompt as long as the app can refresh the IAM Identity Center token silently. When the cached token has expired or isn't there, the app asks the user to sign in, the browser opens, and the new token lands in `~/.aws/sso/cache/`. That cache is shared with the AWS CLI, so a terminal sign-in works too. In both cases the command is `aws sso login --profile <profile>`, such as `aws sso login --profile claude-desktop`.